**Q: I'm new to Zoom integrations and a bit lost. The docs say "Virtual Agent", but the sample code talks about "virtual-assistant" and "liveSDK". Am I right that these are just older names still hanging around?**

Yes. The virtual-agent skill in the partner-built Zoom plugin for Claude (in the GitHub repository anthropics/knowledge-work-plugins) covers this in its versioning and drift reference, under the heading "Naming Drift". According to that reference, Zoom's current docs and product naming use "Virtual Agent". The sample repo's naming still includes three legacy terms: "virtual-assistant", "liveSDK" and the symbol `ZMLiveSDKWebviewController`. When one of those appears in a sample, read it as legacy naming and treat "Virtual Agent" as the current product name.